# Troubleshooting MCP Events: missing list updates and terminated subscriptions

These entries apply to clients of the MCP Events extension (SEP-3415, Final, created 2026-10-05). They reflect the design as accepted, so check the current specification for later revisions.

## `notifications/events/list_changed` never arrives

This notification tells a client that a server's event types have changed. Two things can keep it away.

*The client did not ask.* The only channel for it is a `subscriptions/listen` stream, and delivery is opt-in. Confirm that such a stream is open and that its `notifications` filter (`SubscriptionFilter`) contains the optional boolean:

```jsonc
"notifications": { "eventsListChanged": true }
```

*The server did not agree.* Inspect `notifications/subscriptions/acknowledged`. A server that will honor the request echoes `eventsListChanged` there. The field is absent from the acknowledged filter when the server never declared `listChanged: true` in its `io.modelcontextprotocol/events` capability.

## A subscription ended with `NotFound` or `Unsupported`

Read the `error` in the termination signal to find the cause.

| Error | `data` | Cause |
| - | - | - |
| `NotFound` | `{"kind": "event"}` | The server removed the event type. |
| `Unsupported` | `{"feature": "payloadSchema", "reason": "schema_changed"}` | The payload schema changed in place. |
| `Unsupported` | `{"feature": "inputSchema", "reason": "schema_changed"}` | The argument schema changed in place. |

## The client reports an authorization failure after a schema change

Neither removal nor an in-place change alters what the principal (the authorized MCP identity) may access, which is why servers do not send `Forbidden` for them. A client that shows an authorization error here is misclassifying the termination. The client SDK's job is to fetch `events/list` again and resubscribe against the descriptor that is current.